Leftover objects under `slab/`, `slab-manifest/`, and `media/` should be left untouched for as long as a workspace uses the bucket. That's part of a wider rule for Amazon S3 customer-owned storage in Enterprise Frontier Safeguards (EFS, beta): whatever Anthropic writes to the bucket stays as Anthropic wrote it. If keeping those objects isn't possible, get in touch with your Anthropic account team. The exception is when you're deleting the bucket's storage destination, which has its own cleanup steps.